**Finished paying for the Claude listing in Marketplace. Now what? And did it matter which account did the buying?**

It mattered: subscribing to Claude Models on Google Cloud (Anthropic managed) requires permission to purchase in Google Cloud Marketplace on your billing account.

The subscription step has three parts. You find the **Claude Models on Google Cloud (Anthropic managed)** listing at https://console.cloud.google.com/marketplace, click **Subscribe**, and finish the purchase flow. You've done that much. What remains is to go back to the same listing and click **Manage on Console**, which takes you to the Claude page in the Google Cloud console. The next setup step is enabling the two required services on your project.